A tolerance that cannot be traced to a document counts as an inference rather than a requirement, so the claude-for-manufacturing plugin's `quote-build` skill blocks any `specs` entry lacking `source_ref`. A lighter response applies when only `reading_basis` is missing. Work continues, the tolerance is handled as unverified, and it goes on the estimator's list for Gate 3 (step 8 of the RFQ-to-quote chain). Both rules come from the plugin's intake form contract, whose example includes this complete entry:

```yaml
specs:
  - { characteristic: "flange thickness", nominal: "0.250 in", tolerance: "±0.005 in", reading_basis: general_note, source_ref: "4471-B-drawing.pdf:p2, view B, zone B2; general note 1" }
```